Rolling updates at an aquarium keep cutting off the feeding-log agent in the middle of long tool calls. The containers get a stop signal and are then terminated before they finish.

A self-hosted worker for Claude Managed Agents (beta) should be stopped with SIGTERM and then given time before any hard kill. It needs that time to end an in-flight tool call and to upload changed files to a memory store. Docker's default is to send SIGKILL 10 seconds after the stop signal. Raise the limit to 60 seconds, or to 210 seconds for a Python worker. The image names below are examples:

```bash
docker run --stop-timeout 60 feeding-worker
docker run --stop-timeout 210 feeding-worker-python
```

Under an orchestrator, set the termination grace period to the same number of seconds. Also make sure that SIGTERM actually cancels the worker: the `ant` CLI handles it, while the SDK's `EnvironmentWorker` installs no signal handlers.